**If my session runs out of budget halfway through a workflow, the standard Managed Agents loop bails out, doesn't it?**

It doesn't. In Claude Managed Agents (beta), a `session.status_idle` with stop reason `budget_reached`, or `retries_exhausted` (the agent gave up on an error), leaves the loop that follows dynamic workflow runs still waiting. You add the handling in the idle branch, shown here in Python:

```python
case "session.status_idle":
    if not open_runs and event.stop_reason.type == "end_turn":
        break
    # Handle budget_reached and retries_exhausted here.
```

A run that ends while the session is paused at its budget gets the agent's turn only after you raise or remove the budget. Don't count `retries_exhausted` as done either. If the session doesn't go `running` again on its own, send a `user.message` or read each run's result from `workflow_run.status_ended`.